**The Code connection in Claude Tag**

The Code connection, with GitHub as its example, is required for Claude Tag's GitHub repository work in Slack. It is what lets Claude clone a repository, read the repositories an admin granted for the channel, and open draft pull requests. A channel's connections can be checked by asking `@Claude what can you access from this channel?`, and an admin can add the connection where it is missing.